**Q: Which file types and call-recording tools work with Brand Voice guideline generation? Ours is mostly PowerPoint plus Gong.**

Both are supported. The `/brand-voice:generate-guidelines` command in Tribe AI's Brand Voice plugin for Claude Cowork lists its supported inputs in two groups.

For documents, the formats are PDF, PowerPoint, Word, Markdown and plain text.

For conversation transcripts, the sources are Gong, Granola, Notion meeting notes and manual uploads. Gong and Granola are both reached through MCP connections.

Your PowerPoint decks count as documents and your Gong calls count as transcripts, and the command can build guidelines from any combination of sources, so you can use the two together. Manual upload is also available for transcripts that you hold as files.